The coordinating agent of a wedding-planning product uses no external tool servers at all, so its developer cannot see why starting a session returns a 400 error. The coordinator can pass catering questions to a second agent, and that one connects to a vendor directory at `vendors.example.com`.

The second agent is the cause. In Claude Managed Agents (beta), a cloud environment with `limited` networking checks MCP server hosts for the session's agent and also for any agent it can delegate to. With `allow_mcp_servers` at `false`, its default, every such host must be in `allowed_hosts` or session creation fails.

Listing the catering agent's host resolves the error, as in this Python SDK call:

```python
environment = client.beta.environments.create(
    name="wedding-planner",
    config={
        "type": "cloud",
        "networking": {
            "type": "limited",
            "allowed_hosts": ["vendors.example.com"],
        },
    },
)
```

Setting `allow_mcp_servers` to `true` is the alternative fix.